The `cocounsel-legal:deep-research` skill runs Westlaw Deep Research from the CoCounsel Legal plugin in the anthropics/claude-for-legal repository. Research begins with this MCP tool call, which returns a `conversation_id` and an initial `status`:

```
legal_research_start_deep_research(query, jurisdictions)
```

After that call, the skill tells Claude to inform the user that deep research is underway and to restate the legal question briefly, in natural, professional language. The `conversation_id`, which Claude saves for later calls about the same research, is not to be shown to the user.